**Catalog picker in the Inspector: one row is greyed out, another says "Other domain". Is it safe to click around?**

Nothing connects from that picker, and **Continue** only opens the next step. In the MCP Inspector web client (2.21.0 or later), the picker appears when you import from an AI Catalog, a domain's list of Server Cards, and you choose one server from it.

Each row shows where the server is **Listed by** and where it is **Hosted by**. The **Other domain** badge appears when those two differ. A disabled row is an entry whose card couldn't be fetched or validated, for instance one that answers 404; it stays in the list with the reason shown. Entries describing the same remote URL are shown only once.